Handing a computer to a colleague without handing over Claude's standing approvals in Outlook takes more than signing out. Every allowed connector gets switched off under the + button and "Connectors", which keeps its "Always allow" choice saved but idle. The permission mode menu, in the same row as +, gets set to "Ask before edits". In Settings, turning off "Always allow mailbox search" clears mailbox search and nothing else. Anyone who chose "Always allow on this device" for cross-app work also disables "Let Claude work across files", so that re-enabling it prompts again. These four steps apply to Claude for Outlook.